The console on a self-hosted Claude Managed Agents server is a webpage served at that server's address. People sign in to it through your identity provider. Once signed in, they can create agents and run sessions from the browser. It is one of the components of self-hosted Managed Agents, alongside the server, database, workers, applications and admin CLI.